A product marketer asks Claude in Slack for recent news about a competitor and gets an answer from a web search. Her admin is puzzled, because he never added a search engine or news site to the channel's allowed hosts.

In Claude Tag, web search sits outside the settings he was checking. Domain entries, connectors, and the environment's network access setting are the three allow layers, and they govern network requests: traffic that Claude's isolated sandbox sends to a host, such as an API call, a `curl` fetch, or a package install. Searching happens on Anthropic's servers rather than in the sandbox, so none of the three applies to it.

The admin therefore doesn't add a domain entry to make search work, and editing domain entries, connectors, or the environment's access level isn't a way to control it.